For the next few weeks, a copywriter named Selin wants Claude to approach each brief fresh, with no digging through old conversations and no carried-over context. She hesitates because she wants those abilities back afterward. Her agency is one of the small number of Team and Enterprise organizations on Claude's legacy memory experience.

Both past chat search and memory can be disabled at any time and enabled again when needed. The controls are in Settings > Your Claude, or Settings > Capabilities in the older Settings layout. The search toggle is labeled "Search and reference chats."

When Selin disables memory, she should pick "Pause memory," which keeps what Claude already remembers; "Reset memory" deletes it permanently. If an owner disables memory for the whole organization, she cannot turn it back on herself.